**Q: Claude found a clause I can't approve on my own. Can it work out who should sign off?**

Use the `/escalation-flagger` skill from the Commercial Legal plugin, one of the practice-area plugins for legal teams that you can add for contract work in Claude Cowork. The skill takes a contract issue and routes it to the right approver. It decides who that is from the escalation matrix in your team's practice profile. It also drafts the ask, so you have the request to the approver already written. The practice profile itself is written by another skill in the same plugin, `/cold-start-interview`.